**Finding out which tool is starting**

To log a tool's name the moment its call begins in a Claude Agent SDK stream, with partial messages turned on, you have to tell tool blocks apart from text blocks, since both open with the same event. Look at `content_block_start` events, keep those whose `content_block.type` is `"tool_use"`, and take the tool from `name`. In TypeScript, within the `query()` loop:

```typescript
if (message.type === "stream_event") {
  const event = message.event;
  if (event.type === "content_block_start") {
    if (event.content_block.type === "tool_use") {
      console.log(`Starting tool: ${event.content_block.name}`);
    }
  }
}
```

Python's equivalent lookup is `content_block.get("name")`.